**We automate everything and I'd rather not click through a UI. Is the Console the only way to hook an Azure key up to Claude Platform?**

It isn't. On Claude Platform, the Claude side of setting up a customer-managed encryption key (CMEK) from Azure Key Vault has two routes. You can add the key and attach it to a workspace by hand in the Claude Console, or you can script that part with the Admin API.

The Azure work comes first on either route: create Anthropic's service principal, create or tag the key, and assign the role on the key. Take care when automating, because attaching a key to a workspace can't be undone. The key can't be removed from the workspace or replaced afterward.